A game developer at a small studio keeps her multiplayer backend on Amazon Web Services (AWS). She spends part of each week in a terminal typing commands to look after those cloud resources, and she wonders whether the assistant she already works with, Claude, could handle some of that work with her.

The AWS API MCP Server is made for this. It lets AI assistants manage AWS resources, and it does so using AWS CLI commands, the same kind of command-line instructions she types by hand. She can find it in the Claude marketplace on claude.com, at https://claude.com/marketplace/plugins/aws-api-mcp-server. The listing has an "Add to Claude" link, which opens in a new tab, and that is how she adds the AWS API MCP Server to Claude.